Requests from a web page leave two traces. Browsers attach an `Origin` header to a POST or a cross-site read, and a request made through DNS rebinding arrives with a non-local `Host`. A Claude Code channel's local HTTP server can use both traces to keep pages on the same machine from reaching Claude. Accepting only `localhost` or `127.0.0.1` (with an optional port) and rejecting anything carrying `Origin` gives this TypeScript `Host` and `Origin` check:

```ts
const local = /^(localhost|127\.0\.0\.1)(:\d+)?$/i.test(req.headers.get('host') ?? '')
if (!local || req.headers.has('origin')) return new Response('forbidden', { status: 403 })
```

Team and Enterprise organizations have to enable channels, currently a research preview.